Yuki, a mobile developer, has three small chores in her Claude Code routine. Obsolete items linger in Claude's task list, a coworker mentioned a copy command she never had, and after each pull request she pastes the link into her team's Slack channel by hand.

Claude Code 2.1.20, released January 27, 2026, touched all three:

- It added the ability to delete tasks via the `TaskUpdate` tool, so Yuki can ask Claude to remove the stale ones.
- It made the `/copy` command available to all users.
- It changed the `/commit-push-pr` skill to post PR URLs to Slack channels automatically.

The Slack posting has a condition: it happens when configured via MCP tools, the connections that link Claude to outside services. With that configuration and version 2.1.20 or later, running `/commit-push-pr` shares the link for her.